An office manager at an orthopedic practice wants to hand Claude a batch of referral paperwork in the desktop app on her computer. The tool opens and works, so she assumes that the practice's HIPAA agreement applies to it.

The tool is Cowork in Claude Desktop, and being able to open it proves nothing about coverage. In Claude Enterprise, Cowork in Claude Desktop is an Eligible Service under versions of Anthropic's Business Associate Agreement (BAA) accepted after 12/2/25 only with the HIPAA configuration applied to Claude Code (local mode) and Cowork (local mode). Local mode means a session on the member's own computer. Without the configuration, Cowork in Claude Desktop is available to use but not covered.

Applying the configuration to both products is the Primary Owner's step, so she should ask that person whether it is done before loading referrals.